A founder with a small software team is deciding which market to enter. He is looking for industries where established companies are held back by old technology.

Anthropic's Code Modernization Playbook names four sectors as ripe for disruption because they remain heavily dependent on legacy systems: financial services, healthcare and pharma, retail, and manufacturing. It says this dependence creates opportunities for innovative competitors to capture market share by offering superior digital experiences and operational efficiency. The playbook points to a different weakness in each sector. Bank systems struggle with real-time processing, pharma has aging drug development and clinical trial infrastructure, many retailers run inventory systems developed decades ago, and manufacturers face vendor lock-in from proprietary automation code.